**Q: What wording would you use to get Claude to request several unrelated tool calls together instead of serially, and where does it go?**

Put it in a turn-scoped system message, a one-turn `role: "system"` message in the Claude Messages API, and append it right after the `user` message containing the `tool_result` blocks:

```json
{
  "role": "system",
  "clear_at": "next_user_message",
  "content": "First privately list what you need next; then request every item that doesn't depend on another's result in this one response."
}
```

The text asks for a plan first, then for all independent items in a single response. The next tool results clear it, so append it again when you want it seen. This is in beta and requires the `mid-conversation-system-clear-at-2026-08-21` header. On Claude Sonnet 5.5, send it less often, because that model might ignore a reminder that follows every tool result.